One character in the directory name separates the old and new versions of the Claude Managed Agents road trip planner. In anthropics/claude-cookbooks the two words were joined by an underscore, giving `roadtrip_planner`. After the example moved to anthropics/claude-quickstarts, a hyphen took the underscore's place. A developer looking for the current app under `managed-agents/` in claude-quickstarts should therefore look for the directory `roadtrip-planner`.